**Is there a shared sign-in surface to lock down?**

Security reviewers may ask whether an employee could use a personal Claude login in the agency's deployment, or take an agency login to `claude.ai`. Neither attempt succeeds, so no common sign-in point exists to restrict. Personal Claude accounts are rejected on one side and agency accounts on the other, a separation that is part of Claude for Government.